**Q: Last month a host reboot cut Claude Enterprise off from our internal MCP servers until someone noticed. How do people avoid that single point of failure with MCP tunnels?**

Run the same tunnel in more than one place. A Claude Enterprise MCP tunnel can be served from several clusters or hosts, and each one gets its own install of the tunnel stack. When one cluster or host stops, the tunnel keeps serving through the others.

Two conditions come with this setup. Every install needs the same routes, because any connected tunnel client can receive a request, and each MCP server must accept a request for a session that started through another install. All installs together may also run no more than three tunnel clients, one for each Helm pod or Docker Compose host.